A museum's audio-guide team has a settings file with one blank line left: a slot for telling the Claude API which version of the API their Python script expects. Nobody knows what to type there, or who will keep it current.

With the Anthropic Python SDK, that slot can be deleted. The API version travels in a request header named `anthropic-version`, and the SDK fills it in without being asked. The value it picks is the API version that belongs to the installed major version of the SDK.

```python
from anthropic import Anthropic

client = Anthropic()  # sends anthropic-version automatically
```

Replacing the value is possible, either on the client or for one request. The team should do so only out of need, because overriding default headers might lead to incorrect types and other unexpected or undefined behavior in the SDK.